Access Transparency is an audit feature that records human access to an organization's covered content by Anthropic personnel. It does not grant access and it does not restrict access. The purposes for which Anthropic personnel may access content are governed by the customer's agreement with Anthropic and by the Usage Policies. Those purposes are the same whether or not Access Transparency is enabled.